**I tagged my chat before using Research, but not all the cost landed on my tag. Are there gaps in chat tagging?**

There are a few on Claude Enterprise. Part of each Research run's cost isn't tagged, although the chat's own messages still count under its project or tags. For chat tags more generally, some background work goes untagged. If a tag can't be checked in time, your message still sends, just without the tag, and that usage can't be tagged afterward. Separately, organization and personal data exports may not include chat tags yet, so a tag missing from an export doesn't necessarily mean it was never applied.